# Decision Guide: Which ASM Document Does a Field Belong In?

The instrument-data-to-allotrope skill in the Bio-Research plugin (`anthropics/knowledge-work-plugins` on GitHub) has a field classification guide whose decision tree sorts any instrument field into a location in the Allotrope Simple Model (ASM). The tree asks what the field is about, and the answer picks the document.

**Is it about the instrument itself?** Hardware specs belong in `device-system-document`. Software and files belong in `data-system-document`.

**Does it describe the sample?** A sample's ID, name, type and batch go in `sample-document`.

**Is it a setting?** Configurable parameters are filed under `device-control-aggregate-document`.

**Is it an environmental condition?** Temperature, humidity and the like go to `device-control-document`.

**Was it read directly?** Raw instrument output is placed in `measurement-document`.

**Was it computed?** Ask what computed it. A value derived from other measurements goes to `calculated-data-document`; one that came out of a processing algorithm goes to `processed-data-document`.

**Is it a time?** The moment of measurement is `measurement-time` in `measurement-document`. The start and end of a run are held in `analysis-sequence-document`, as `analysis-sequence-start-time` and `analysis-sequence-end-time`. The guide's timing table adds one more case, the data export time, which is a custom field in `data-system-document`.

**Does it say who did the work?** The operator's name is the `analyst` field of the `<technique>-document`, the document that holds per-run or per-sequence data. It is not written into individual measurements. For a reviewer, the guide calls for a custom or extension field.